Human review of every deliverable before it reaches a client remains the practice at PwC, where teams use Claude for PowerPoint inside their everyday Microsoft 365 tools to turn complex analysis into clear client stories. Staff put their own effort into testing the thinking, sharpening the insight and shaping the recommendation. That description, quoted by Anthropic on December 16, 2026, was given by PwC US's Anthropic Alliance Leader and Principal, Sanjay Subramanian.